The Claude Enterprise organization default model applies to new conversations in chat, Claude Cowork, the unified Claude experience, Claude Code (CLI 2.1.199 or later), and Claude for Microsoft 365. If the selected model isn't available in a product, Anthropic's recommended default is used there. A model pinned for Claude Code through managed settings takes precedence over the organization default for the CLI and IDE.